**Q: I started a Claude Code session on Sonnet 4.6 before it was removed. It got upgraded to the newer model on its own, right?**

Not necessarily. Claude Sonnet 4.6 left the Claude Code model list on the Pro, Max, and Ultra plans as of December 17, 2026, but sessions begun on Sonnet 4.6 may not have switched models automatically. To move one yourself, type this command in the session:

```
/model
```

Then choose Claude Sonnet 5.5, the replacement Anthropic recommends, from the menu that appears. A model change in Claude Code takes effect immediately.